Imagine that the leftover eval failures of a Claude-powered app are sorted and land in twelve dimensions, none with more than 2 failures and none covered by the artifact under tuning. Continuing the serial hill-climbing loop, one change per round, is the slower choice here, because ten such rounds cover less than a single round that handles every dimension together. That single round, with minimal coverage drafted for each uncovered dimension and applied at once, is the breadth pass.